**No batches and no self-paid fallback**

Two symptoms point to the same cause in the linked billing beta on the Claude API. First, creating a Message Batches batch fails with `403 permission_error` and no error code to explain it. Second, the usual workaround for several billing errors, resending the request with your own organization as payer, isn't open to you. Both follow when Anthropic has limited your organization to billing customers, meaning that the linked customers' Claude organizations must pay for the requests you send.